**Q: We got `schema_compilation_rate_limit_exceeded`. One colleague says consolidate our schemas, another says slow the traffic down. Who's right?**

Either can be, depending on your setup. The error appears on Claude Opus 5.6 and Claude Sonnet 5.6 when an organization uses up its share of time to compile JSON output schemas. The general remedies are to retry later or to send fewer different schemas, which supports your first colleague.

The second colleague is right if you run on Amazon Bedrock or Vertex AI, or with HIPAA readiness or a customer-managed encryption key. In those cases the error is more likely even with one schema, so the advice is to send more slowly. When searching logs, expect a 429 on the Claude API and a 529 on Bedrock and Vertex AI.